A new hire on a home-renovation estimator for Mac is tracing why one Claude reply felt slow. He lists the network hops as app, Apple, Anthropic, and back, reasoning that a call made through an Apple framework must pass through Apple.

His list has one hop too many. The app uses Claude for Foundation Models, the beta Swift package that serves Claude through Apple's Foundation Models framework on the OS 27 betas. Its requests travel straight from the app to the Claude API, at the default `baseURL` of `https://api.anthropic.com`. Apple sits outside that request path and sees neither the prompts nor the responses.

The framework contributes the `LanguageModelSession` API that his Swift code calls. When he redraws the trace, the estimator's prompt about tile quantities goes to the Claude API and the reply comes back from it, with no stop at Apple.